A seasonal pumpkin-farm business uses Claude in Microsoft Foundry to answer visitor questions for two busy months a year. Its developer has started sketching a small script that would warn the owner when the account's funds run low and remind her to top up before October.

No such script is needed. Claude in Microsoft Foundry bills through the Azure Marketplace, and the charges appear on the Azure bill. Usage is expressed in Claude Consumption Units (CCUs), the unit in which Claude usage on Foundry is denominated. CCUs are not prepaid credits, so there is no CCU balance to refill and no commitment to make in advance.

Usage is metered hourly and invoiced monthly in arrears, that is, after it has happened. To keep the owner informed about the busy season, the developer can use Azure's Cost Management, which monitors and forecasts Claude costs.